**Finding when an environment key was generated**

What the Claude Console labels an environment key is an environment access token in the Claude Compliance API. Generating one leaves a record in the activity feed at `GET /v1/compliance/activities`. That record identifies the new token by `token_id`, names the environment it opens through `environment_id`, and can include a `token_name` when a name was supplied at generation. The activity type for this event is `environment_token_minted`.